**OpenTelemetry export in Claude Desktop on third-party (3P)**

The OpenTelemetry export in Claude Desktop on third-party (3P) sends session activity to a collector that the organization runs itself. It operates independently of whatever telemetry the app sends to Anthropic. For environments that disable Anthropic-bound telemetry, this export is the recommended way to retain an audit trail. Administrators should know its limit: the exported data isn't a complete record of a session.